Before moving on in an earnings update, Claude has to have opened and read the actual earnings materials and seen the press release confirming the quarter. It must also have noted today's date, searched actively for "latest" or "most recent" earnings, found the release date, confirmed it is within 3 months, and avoided assuming the quarter from today's date alone. These items form the mandatory verification checklist in `workflow.md` of the earnings-analysis skill in Anthropic's anthropics/financial-services repository.